WSL, short for Windows Subsystem for Linux, lets the `ant` CLI (the command-line tool for the Claude API) be installed on a Windows computer. Inside WSL, run the same curl command used on macOS and Linux:

```bash
curl -fsSL https://platform.claude.com/install/ant.sh | sh
```

One condition comes with this setup. When the CLI sign-in is made inside WSL, the code that calls the Claude API must run inside WSL too, because that is how it finds the sign-in.